Upload once, ask many times, delete afterward: this three-step pattern avoids re-uploading a report for every Claude Messages API request. Step one stores the PDF and yields an ID. Step two sends a separate request per prompt, pairing the text with a `document` block that repeats the ID. Step three removes the file. The feature behind the pattern is the Claude Files API, reached in Python through `client.files` (SDK 0.124.0 or later, no beta header, not on Amazon Bedrock or Google Vertex AI).

```python
import anthropic
from pathlib import Path

client = anthropic.Anthropic()

report = client.files.upload(file=Path("report.pdf"))
doc = {"type": "document", "source": {"type": "file", "file_id": report.id}}

for prompt in ["Summarize the key findings.", "List the recommendations."]:
    response = client.messages.create(
        model="claude-opus-5-6",
        max_tokens=16000,
        messages=[{"role": "user", "content": [{"type": "text", "text": prompt}, doc]}],
    )
    for block in response.content:
        if block.type == "text":
            print(block.text)

client.files.delete(report.id)
```